**Our client treats `x-should-retry: false` as fatal**

*Years of habit: header says false, we abort. For plugin uploads through the Claude Platform Plugins API, is that correct?*

Not on its own. `x-should-retry: false` only warns against repeating the request without a check. The checks for whether an upload was stored still apply. After Create a plugin, send the create again and read the response. After Create a version, list the plugin's versions, go on with a newer one if it is yours, and otherwise upload again.

One case does end the run. If an upload returned `registration_pending` and the repeat upload returns `registration_pending` again with `x-should-retry: false`, stop and contact support with the `request_id`.